**Just got `agent_abc123` back from creating my code reviewer in Claude Managed Agents. What do I send next to actually get a review session going?**

Send `POST /v1/sessions` with the beta header `anthropic-beta: managed-agents-2026-04-01`. A session needs an agent that already exists, so you did the steps in the right order. A code-review session body looks like this:

```json
{
  "agent": { "type": "agent", "id": "agent_abc123", "version": 1 },
  "environment_id": "env_abc123",
  "async_tools": { "type": "enabled" },
  "title": "Code review session",
  "resources": [
    {
      "type": "github_repository",
      "url": "https://github.com/owner/repo",
      "mount_path": "/workspace/repo",
      "authorization_token": "ghp_...",
      "checkout": { "type": "branch", "name": "feature-branch" }
    }
  ]
}
```

`agent` points at the reviewer you created and `environment_id` at an environment made with `POST /v1/environments`. The body also enables `async_tools`, labels the session through `title`, and mounts the repo through `resources`. The response includes a session ID such as `sesn_abc123`.